A game studio's playtesting agent collects large state dumps after each move. Its developer added a few lines that strip older dumps out of the message history before the next Claude API call, and now plans to run that same code on a different Claude model.

Rewriting earlier turns on the client has two effects. It breaks the prompt cache from the edited point onward, as every edit does. On models that run the preserved-thinking check, it also invalidates the thinking that came after the edit.

The pruning code therefore needs a gate based on whether the model in use runs that check, and the developer settles that question before switching models. Where a client-side prune is used, it belongs at natural boundaries such as the end of a level. Server-side context editing or compaction is the other way to deal with bulky results in a long loop.